A molecular biologist has found a paper that matters for his project. His usual next step is to open several more database sites and hunt by hand for the genes, sequences and similar studies tied to it.

Claude's PubMed connector can follow those links for him. It primarily accesses PubMed and PubMed Central, the citation database and its free full-text counterpart. It can also find related articles across NCBI databases, and it can discover related data in other NCBI databases, like Gene, Protein and Nucleotide, when he asks Claude to find connections. Prompts such as these do the job:

- "Find genes associated with this article"
- "Show me protein sequences referenced in this paper"
- "Are there any nucleotide sequences linked to this study?"
- "Find similar studies to this one"